A lab technician has used a no-cost account for months and now wants help with programming scripts and a way to set up jobs that run later. He asks what paying would add. On Anthropic's pricing page, Claude's three paid individual plans, Pro, Max and Ultra, share ten features that Free lacks.

Two match his request directly: Claude Code, and handing off and scheduling tasks. The rest are Claude Data, Claude Duet, Claude for Google Workspace (in beta), Claude for Microsoft 365, Claude for Microsoft Outlook, Claude in Chrome, Claude Science and Research. Claude Duet carries a condition, since its availability depends on the billing country. All ten are marked Yes on Pro, so he doesn't need Max or Ultra to get them.